**Question:** I've been using Claude in Chrome for a while and I'm tempted to hand it everything. Is there browser work I shouldn't bother delegating?

**Answer:** There is, and it falls into three groups. One-time tasks that take less time to do than to explain, like a single click, a simple copy-paste or a quick edit, are better handled yourself. Highly subjective decisions that call for nuanced judgment also belong with you. The third group is learning by doing: when your goal is to explore a new tool or understand a workflow, work through it personally. Save Claude in Chrome, the extension for paid plan users, for things like filling forms or repeating a well-defined workflow.